Every pod in a hardware chain's on-premise Kubernetes cluster already holds an identity token that Kubernetes projects by default. The engineer behind the chain's DIY-advice assistant wants Anthropic to refuse those general-purpose tokens and honor only one minted for the Claude API.

In Workload Identity Federation (WIF), the `audience` value does this, and it must appear in two places. First, require it in the federation rule, which decides what tokens Anthropic will exchange:

```json
"match": {
  "subject_prefix": "system:serviceaccount:advice:diy-assistant",
  "audience": "https://api.anthropic.com"
}
```

Second, put exactly the same string on the pod's `serviceAccountToken` projection:

```yaml
- serviceAccountToken:
    audience: https://api.anthropic.com
    expirationSeconds: 600
    path: token
```

The projected token then carries `aud: ["https://api.anthropic.com"]` and satisfies the rule, while default-audience tokens are rejected. A rule that omits the `audience` matcher also matches those default-audience tokens, so always set one.